**Tools for examining or stopping a chaos experiment run**

To retrieve an execution of a chaos experiment along with its artifact, log or report, Claude has `get_execution`, `get_execution_artifact`, `get_execution_log` and `get_execution_report`. Metrics are handled by `get_execution_metric`, `list_execution_metrics` and `list_metric_label_values`. Analysis and cancellation have their own tools, `analyze_execution` and `cancel_execution`. This group of nine belongs to the Steadybit connector listed in the Claude marketplace.